**Starting teammates with different permission modes**

Giving one teammate a certain permission mode and another teammate a different one, at the moment they are created, is something Claude Code doesn't currently allow. Plans that depend on choosing a mode for each instance as it launches need another approach. The constraint belongs to the experimental agent teams feature, in which a lead session coordinates several teammates, and it is the lack of per-teammate permission modes at spawn.